How many requests does it take before an agent begins working in Claude Managed Agents (beta)? The count is either two or one. In the two-request pattern, an application creates a session, meaning an instance of its agent inside an environment, and afterwards posts a user event to it. In the single-request pattern, the opening events travel with the creation request, so the agent loop is launched immediately and the session's status is `running` from the outset. The field that makes this possible is `initial_events`, and it must hold at least one event.